Lucía teaches a web development evening class. Her students' projects tend to pile database calls, rules and routing into one huge file, and she wants them to tell their coding assistant where each kind of code belongs.

She could show them the layout prescribed by the sample REST API prompt for Claude Code in Anthropic's guide "Scaling agentic coding across your organization", which says to organize code with clean architecture:

```
/src
  /controllers    - Request handling logic
  /services       - Business logic layer
  /models         - Data access layer
  /middleware     - Custom middleware (auth, validation, etc.)
  /routes         - API route definitions
  /utils          - Helper functions
  /config         - Configuration files
  /validators     - Input validation schemas
/tests          - Test files mirroring src structure
/docs           - API documentation
/migrations     - Database schema migrations
```

Request handling, business logic and data access each get a separate folder under `/src`. Outside it, `/tests` mirrors the src structure, `/docs` holds API documentation and `/migrations` holds schema migrations. A one-line note on each folder says what belongs there.